For client-side pruning (collapsing bulky tool results to one-line extracts when a work phase ends), one caching rule applies on Claude models that do not run the preserved-thinking check. The technique still works there, provided the message array stays byte-identical between prunes. Each prune then costs one cold miss of the Claude API prompt cache. Without that discipline, the conversation takes a new miss on every turn. Models that do run the check are different: there a prune invalidates every later thinking block.